A developer named Irina believes her assistant's session in Slack is stuck. She has typed "please reset yourself" and "start over" in various phrasings, hoping one of them triggers a reset.

Claude Tag, Claude working in a Slack workspace, has commands for cases like this. A command is an exact word starting with `!` that runs a fixed action, so the wording has to match. For a stuck session, the command is:

```text
!restart
```

Irina should first make sure the session really is stuck. A quiet thread under the working indicator means Claude is working, and long tasks can take a minute or more before the first reply. If she only wants to interrupt Claude in a channel thread, she can select **Stop** on the indicator; a DM has no **Stop** button.